**Create Tunnel Certificate and List Tunnel Certificates**

Create Tunnel Certificate and List Tunnel Certificates are deprecated endpoints in the Claude API's organization MCP Tunnels group. They share a single path, the tunnel's path followed by `/certificates`, and the HTTP method tells them apart. Create Tunnel Certificate uses POST, while List Tunnel Certificates uses GET. The `{tunnel_id}` placeholder holds the ID of the tunnel.

```
POST /v1/organizations/tunnels/{tunnel_id}/certificates
GET /v1/organizations/tunnels/{tunnel_id}/certificates
```